`maxEffortLevel`, the Claude Code setting that admins use to cap the effort level, can go in either of two places. One is the top level of the Claude Code settings. The other is under `modelSettings`, where the cap is written for an individual model, so the limit is set per model.